**A live thread that refuses delayed tool output**

Not every stored conversation on the Claude Messages API can take an async tool's output delivered in a later request. Certain message threads (beta header `message-threads-2026-08-12`) never accept these late results, however recently they were used. Nothing warns you ahead of time. The continue request that carries the result simply comes back as a 404, and its error code is `thread_not_found`, the same code an expired thread produces.